**Q: I set up a bundle for one of our Slack channels in Claude Tag. The channel is still on the version from the earlier Claude in Slack app, but the bundle should apply either way, right?**

No. Claude Tag bundles, which admins attach to a scope such as a workspace or channel and which shape what Claude can reach there, apply only where the **New** Claude Tag version answers. In a channel where the Legacy version is still in effect, the bundle doesn't apply, and Claude doesn't answer `@Claude` mentions there either.

To put the bundle to use, open the channel's page under **Claude's access > Channels** in the Claude Tag admin settings. On the **Advanced** tab, set **Claude Tag version** to **New**.